A Claude Managed Agents session on Amazon Bedrock can be given a new name that people can read, anywhere from 1 to 500 characters long, so an empty string is too short. The name goes in the optional `title` body parameter of the beta Update Session endpoint, `POST /anthropic/v1/sessions/{session_id}`. With a null value the current name is kept, which means this body does not rename anything:

```json
{"title": null}
```